**Trace: one held wait call, two interruptions**

This trace follows a Python agent on the Claude Messages API, extended from the sample async tool loop to support progress updates and live user input. A search-index rebuild is running as an async tool call. Claude has called only `wait`, the wait tool, and the application is holding that call, which means leaving it unanswered for now.

**The rebuild emits new output.** The output would go out as a progress update: another `tool_result` for the same call. Its `status` is `"running"`, exactly as in the call's first result, so `add_results`, the function that writes results into `messages`, can't use that field to tell them apart. It needs the distinction anyway.

**The loop considers skipping the update.** It must not decide yet. During a hold, Claude's response isn't stored, so `last_results`, the record of the results in the last message while no response follows it, still shows the results from before the response. The decision comes only after `add_response` stores the response. If the update is skipped, the loop keeps its output and sends no request.

**The user types "How far along is it?"** The wait should end now. The loop builds a `user` message with the tool results first, including the answer to `wait`, and the question after them.

**The same question at another moment.** Had Claude ended its turn with the rebuild still running, the loop would be in its other waiting place. A user message has to end that wait too.